To receive Claude's tool calls while they are being written, a Python tool loop on the Messages API needs one change at the line that sends the request. Where the loop calls `client.messages.create(...)` and waits for a finished response, it calls the streaming method instead:

```python
client.messages.stream(...)
```

The Claude Academy lesson that demonstrated this swap dates from September 2026 and used Claude Sonnet 5 (`claude-sonnet-5`), so newer models may give different results.